**Which tools do the prompt snippets target?**

A developer who writes the system prompt and sends requests straight to the Claude API is the intended user of the Claude Opus 5.6 prompt snippets. Those snippets adjust behaviors like research depth and plan-sharing in the developer's own application. The situation differs when the tool in use handles prompt and request construction on its own. Claude Code is such a tool, so copying the snippets into it is unnecessary.